Drafting an onboarding email for a company-wiki product, a writer types: "Once Anthropic accepts your application, you're covered." The email goes to business clients who apply to Anthropic for zero data retention (ZDR) on Covered Models, and that sentence names the wrong starting point.

Anthropic's approval determines which end customers can use ZDR. It doesn't move any requests. The wiki vendor runs two Claude API workspaces, one with ZDR and one with 30-day retention, and a client's traffic stays in the second until the vendor reroutes it. The vendor does so after the client's user profile, retrieved by ID, shows the `data_retention_exemption` status as `active`.

The platform should tell each end customer that ZDR applies only after their traffic is moved, so the email needs to say exactly that in place of the original sentence.